`service_tier="standard_only"` keeps a Claude Messages API request off Priority Tier and serves it from standard capacity alone. The setting matters to organizations with a Priority Tier commitment (no longer sold, and part of the legacy service tiers feature), because their requests otherwise use Priority Tier by default. Standard tier gives best-effort availability, with the request prioritized alongside all others. In the Python SDK:

```python
import anthropic

client = anthropic.Anthropic()

message = client.messages.create(
    model="claude-sonnet-4-6",
    max_tokens=1024,
    messages=[{"role": "user", "content": "Summarize this week's tickets."}],
    service_tier="standard_only",
)
print(message.usage.service_tier)
```